Honeybadger's official MCP server, listed as a plugin in the Claude marketplace, supports two levels of account access. A user who connects an AI assistant to it can grant either read-only access or read/write access to their Honeybadger account. The listing words the option this way: "Grant read-only or read/write access to your account."